A directory such as `/work` can be listed as writable and still turn out read-only. On Linux and Windows this happens when a write deny covers the same path or a parent of it, as in `allowWrite: ["/", "/work"]` combined with `denyWrite: ["/"]`. Turning on debug logging (`SRT_DEBUG`) reveals the conflict with a warning that names the two paths. The behavior follows from the rule in Anthropic Sandbox Runtime (srt) that a write deny takes precedence.